**Q: Files are attached. Is there anything else to set up before Claude can draft a clinical trial protocol?**

Yes, two additions are required: the sample Clinical Trial Protocol skill, which you name in your prompt when asking for the draft, and the Clinical Trials connector, which searches ClinicalTrials.gov.

The skill has its own prerequisites. It needs both code execution and web search. Review the skill's README section before you use it.

The PubMed connector, which lets Claude search published studies, is optional. With the skill and the Clinical Trials connector in place, send a prompt naming your drug, condition and planned primary endpoint.